Sourcegraph serves a global user base with its code intelligence tools, and Anthropic's case study says Claude's analysis allowed the company to identify and address regional performance feedback. That led to more tailored solutions for users around the world. According to the study, the approach contributed to improved customer satisfaction and retention through faster issue resolution.